**`allowedMcpServers` and the Artifacts server**

`allowedMcpServers` stopped blocking Claude Code's own Artifacts server in version 2.1.337, released December 4, 2026. The change was limited to that one setting. Two other controls kept their effect on the Artifacts server: `deniedMcpServers` still blocked it, and so did the organization's Artifacts setting. An administrator relying on `allowedMcpServers` alone to keep that server out lost the block with this version.